**Worked example: a prospect intake with two CRMs**

An advisor runs `/prospect-intake` from Anthropic's Claude for Financial Advisors plugin and chooses to have the prospect's files found in connected tools. Tools are available for both Wealthbox and Redtail, two client relationship management (CRM) systems. The skill's "Ask-Once, Then Route Convention" applies, and its order is fixed.

Claude is first to say which CRM it is searching and that a question will follow. It searches Wealthbox and finds nothing. Checking Redtail next is forbidden, since a new prospect often isn't in either system. The skill has Claude ask which CRM is the book of record instead: "I didn't find [prospect] in Wealthbox — is Redtail where you keep prospects, or should this go into Wealthbox as a new contact?" The same question would have come at the same moment after a match, several candidates or an unreadable error.

The advisor names Redtail. Before its first Redtail call, Claude is to offer a way to avoid the question at the next intake. The advisor pastes this into Settings → General → Instructions for Claude, filling in the CRM name:

```
For new prospects, treat [CRM] as the book of record. Don't ask me to choose again.
```

Claude can't write those settings, so the skill bars it from offering to save the line or saying it has done so.

From here, CRM searches and writes go to Redtail only. Suppose the search returns two contacts with the prospect's name. The skill forbids pulling from or attaching to either until the advisor confirms the right one, because a name match alone is never enough. Matching file names and email subjects are likewise shown to the advisor and confirmed before any content is read.